**Q: I assumed raw video injection in the Zoom Video SDK is only for playing back recorded clips. Is that all it's good for?**

No, pre-recorded playback is one of four uses. The Send Raw Video example in the Zoom plugin (part of Anthropic's knowledge-work-plugins repository) covers injecting custom video frames into a Zoom Video SDK session on Windows, and it lists these use cases: a virtual camera with custom content, video filters or effects, pre-recorded video playback, and computer-generated graphics. The frames can come from a file, from a camera, or from code that generates them. The example's own `GenerateTestFrame` function takes the last route and draws a color gradient that changes over time.